**What is the OneSignal plugin for Claude Code, in a nutshell?**

It is a plugin listed in the Claude plugin marketplace that offers OneSignal onboarding for coding agents. You use it from Claude Code to bring your own app onto OneSignal, and it covers three jobs. It installs the OneSignal SDK, the library your app uses to work with OneSignal. It sets up your push credentials, such as an Apple APNs key or a Firebase Cloud Messaging service-account file. Last, it verifies that a real notification reaches your device, so the process ends with a delivered message rather than with the code changes alone.